Ski season opens in six weeks, and a rental-shop booking assistant plans to let every shop sign in, approve the app and cover its own Claude usage from day one. The engineer sizing the work wants to know how stable the foundation is.

That approval flow runs on Claude Platform OAuth, which Anthropic offers as a Beta Service. It is prerelease software, and it might not be suitable for production use. Three things can change while the beta lasts: endpoints, parameters and behavior. The plan should therefore leave time for revising the integration, and the team should decide deliberately whether a seasonal launch can depend on it.

The terms come from two places. One is the Service Specific Terms, and the other is the company's own agreement with Anthropic, such as the Commercial Terms of Service.